The `--workdir` flag of the `ant` CLI worker, and the matching `workdir` option of an SDK worker (Go: `Workdir`), set the working directory of a self-hosted sandbox worker in Claude Managed Agents (beta). A worker is the process on your own host that claims sessions and runs their tools. When neither setting is supplied, the worker uses the current directory. The default is not `/workspace`: that path is the working directory chosen in Anthropic's self-hosted samples, and Anthropic's cloud sandboxes keep skills and repositories there.

```bash
ant beta:worker poll --workdir /workspace
```